**Q: Which Claude plans let us sign in with SSO? We're on Team and someone told me it's Enterprise-only.**

That's not right. Single sign-on (SSO), where people log in to Claude through your company's Identity Provider such as Okta or Google Workspace, is offered on Team plans, on Enterprise plans, and for Claude Console organizations. Your Team plan qualifies. To configure it on Team or Enterprise you need to be an Owner or Primary Owner, and in a Console organization you need to be an Admin.